Pinning an AWS trust policy, a gateway, or another federated-access rule to one Claude Tag agent's subject doesn't always limit access to a single channel. The rule accepts a token from every session that can use that agent, and several sessions can do so after a public channel has been shared inside an Enterprise Grid. Sessions in other public channels shared in that manner are an example, because they can use the shared channel's agent ID.